A fitness studio's import script crashes partway through loading class descriptions that Claude generated in bulk. It assumes that every entry holds a reply, and it hit one that held an error.

Results from Claude's Message Batches API come in four kinds, and the code has to check which kind it has. In the TypeScript SDK, `client.messages.batches.results` is awaited and then iterated with `for await`. Each item's `result.result.type` is `"succeeded"`, `"errored"`, `"canceled"` or `"expired"`:

```typescript
for await (const result of await client.messages.batches.results(
  messageBatch.id,
)) {
  switch (result.result.type) {
    case "succeeded":
      console.log(result.custom_id, result.result.message.content);
      break;
    case "errored":
      console.log(result.custom_id, result.result.error.error.type);
      break;
    case "canceled":
    case "expired":
      console.log(result.custom_id, result.result.type);
      break;
  }
}
```

With the `switch` in place, the script reads `message` in the `"succeeded"` branch alone and logs the other three kinds by `custom_id`, the label given to each request.